A dental clinic's reception agent uses two outside systems. The clinic's application looks up open appointment slots itself, while a script in the agent's sandbox calls a text-message service. Which keys does the agent need, and where do they go?

In Claude Managed Agents (beta), secrets that the agent uses belong in a vault. The text-message key is stored there, and the vault is attached by passing its ID in `vault_ids` (Java: `vaultIds`; PHP: `vaultIDs`; C#: `VaultIds`; Go: `VaultIDs`) when the session or deployment is created. Keys stay out of system prompts, agent definitions, and messages.

The scheduling key needs no vault credential at all, because the application holds it and runs the call. A support agent whose order lookup is performed by the application is in the same position. Environment variable credentials are not available with self-hosted sandboxes.